Lena, a freelance developer, ran an AI scan over an open-source library she depends on and now has thirty possible bugs she is tempted to forward in bulk. Anthropic's post "Preparing your security program for AI-accelerated offense" warns that the quality of upstream reports determines whether anyone acts on them, whether the code is a dependency, an open-source project or a vendor product. According to the post, open-source maintainers are already receiving large volumes of low-quality automated reports, and many have started ignoring anything that looks AI-generated. Adding to that volume without adding signal makes the problem worse for everyone, including the reporter. Anthropic's standard is that a report should be sent only when a human has verified it and is willing to put their name on it, so Lena should check each finding first.